**Design note: three boundaries of a Go service built on Claude Managed Agents**

Our service talks to Claude Managed Agents through the Go SDK's beta namespace at three points: data going into a session, tool results going back to the agent, and webhooks coming in over HTTP.

**Input data.** Files are attached when the session is created. `client.Beta.Sessions.New` receives `Agent` and `EnvironmentID`, plus a `Resources` list in `anthropic.BetaSessionNewParams`. Each already uploaded file becomes an `OfFile` entry stating which file to mount and where:

```go
Resources: []anthropic.BetaSessionNewParamsResourceUnion{{
    OfFile: &anthropic.BetaManagedAgentsFileResourceParams{
        FileID:    file.ID,
        MountPath: anthropic.String("/data.csv"),
    },
}},
```

**Tool results.** Custom tools execute in our process after the agent emits `agent.custom_tool_use`. Our rule is that `evaluated_permission` on that event is read first: `ask` waits for confirmation before the tool runs, and `deny` is left unexecuted and unanswered. For calls that do run, the output is posted as a session event. We call `client.Beta.Sessions.Events.Send` with the session ID and an `anthropic.BetaSessionEventSendParams` whose `Events` slice of `anthropic.BetaManagedAgentsEventParamsUnion` sets `OfUserCustomToolResult`. That field points to an `anthropic.BetaManagedAgentsUserCustomToolResultEventParams` carrying `CustomToolUseID` and `Content`.

**Webhooks.** The HTTP handler leaves signature checking and parsing to the SDK:

```go
event, err := client.Beta.Webhooks.Unwrap(rawBody, r.Header)
```

`Unwrap` takes the raw body and the request headers, verifies the signature using `ANTHROPIC_WEBHOOK_SIGNING_KEY`, and hands back the parsed event. The deployment therefore has to supply that key. Routing inside the handler is a `switch` on `event.Data.Type`.